**I assumed "review this fund" would be a safe, neutral way for the Claude for Financial Advisors plugin to phrase a health flag, since it doesn't say to sell anything. Is that allowed?**

No. A fund-health flag is a health flag that a connected platform returns on a fund held in a portfolio, and the plugin's fund-health rules tell Claude to word it as something to discuss, "never as a move on the holding (review, swap, trim, sell)." Review is on that list next to swap, trim and sell, so it counts as a move even though it sounds mild.

The acceptable framing presents the flag as a discussion topic, attributed to the platform that raised it, with no action attached to the holding.